**Case study: two ways of buying Claude under one roof**

A holding company acquires a software firm. The holding company uses Claude Enterprise (claude.ai), with a parent organization above several child organizations. The acquired firm builds on the Claude API through a Claude Console (Claude Platform) organization. A data engineer is asked to report usage and cost for both.

She begins by searching Claude Console for the parent organization, intending to create an Admin API key there. She finds nothing, and that is expected: Claude Enterprise parent organizations don't show up in the Console and carry no Admin API keys. For them, an Analytics API key is the only path to usage and cost data.

Next she lists what each side can call.

| API | Acquired firm (Console) | Holding company (Enterprise) |
| --- | --- | --- |
| Usage and Cost Analytics API (beta) | Admin API key (`sk-ant-admin01-...`) or another Admin API credential | Analytics API key |
| Usage and Cost API (legacy) | Admin API key or another Admin API credential | Not available |
| Claude Enterprise Analytics API cost and usage endpoints (legacy) | Not available | Analytics API key |

Each legacy option serves one side only. The beta Usage and Cost Analytics API is the single row open to both, though each side presents its own type of key.

The holding company also has Centralized Management, which helps with its child organizations. An API key with the `read:analytics` scope, created at the parent organization level, can read usage and cost across the parent's child organizations in one report. That combined report comes through the Usage and Cost Analytics API, so she builds on it.